**What does Trail of Bits think Claude is especially suited to?**

Two things: rapid prototyping and exploring security-related ideas. The company's words, from its listing in Anthropic's Powered by Claude directory, are "Claude is ideal for rapid prototyping and exploring security-related ideas." That is Trail of Bits's own assessment. The same listing explains the setting for it: Trail of Bits uses Claude in program analysis for security and vulnerability research in source code, and it builds custom tools aimed at specific vulnerabilities. Powered by Claude is the curated list on claude.com of businesses that use Claude.